Good candidates from non-traditional paths are disproportionately screened out when a mere preference is treated as a disqualifying requirement, and the applicant field gets smaller for no reason. To prevent this, disqualifying criteria are held to three or four honest items, such as a legally required license, availability for the real shift, or, where the role involves driving, a clean driving record. That limit on the must-have tier comes from the rubric reference of hiring-screener, a skill in Anthropic's Small Business plugin.